The owner of a small candle business wants an assistant that reports how sales are going and drafts better product descriptions. Her developer has to show that the numbers are looked up and that no description goes live during drafting.

Two merchant flows in the commerce-builder plugin for Claude Code (anthropics/commerce-agents) apply, and the `/add-commerce-flow` command lists what their eval cases should pin. For `performance-insights`, figures follow a snapshot or metrics read, checked with `calls_one_of`, and the agent reports no segment that the data cannot produce. The flow's read tools include `get_business_snapshot` and `query_metrics`. For `catalog-listings`, an edit is staged after a `get_listing` call, checked with `staged_change_kinds`, and is never applied, checked with `no_applied_changes`. Staging an edit uses `stage_listing_update`, while applying a change is a separate tool, `apply_change`.